A developer is building an agent on Claude Opus 5.6 that refactors a video game's codebase over long sessions. He wants older history summarized automatically and plans to raise the effort level for hard tasks. His output limit was copied from an earlier, smaller project.

Threshold compaction, the beta Messages API feature (header `compact-2026-01-12`, strategy `compact_20260112`) that summarizes older context at a token threshold, handles the history. The copied limit needs checking, because `max_tokens` also caps the summary, and too low a value can truncate or lose it without an error.

Claude Opus 5.6 (`claude-opus-5-6`) writes long summaries, so `max_tokens` should be at least 16,000 on that model. When he runs it at the `xhigh` or `max` effort level, he should set `max_tokens` to at least 64,000 and stream the response.